**The Retry button on the Plugins page**

**Retry** appears in the banner that Claude Desktop on 3P shows on the **Plugins** page when a plugin marketplace, a `marketplace.json` catalog of Claude plugins, fails to load. The banner states the reason for the failure. Fix that cause on the device first, then click **Retry**. The marketplace's plugins then show up on the **Plugins** page, and the app doesn't need to be restarted.